Whether a developer attaches an uploaded PNG or an uploaded PDF to a Claude Messages API request, only one value in the content block depends on the kind of file. A PNG goes in a block typed `"image"`, while a PDF or text file goes in one typed `"document"`. The `source` inside either block is the same file source: type `"file"` plus the `file_id` returned by the Files API, a feature that Amazon Bedrock and Google Vertex AI lack. This Python helper varies just that one value.

```python
def file_block(block_type, file_id):
    # block_type: "image" or "document"
    return {"type": block_type, "source": {"type": "file", "file_id": file_id}}
```